**Revoke API Key and 5xx errors**

The Claude API's Revoke API Key endpoint (`POST /v1/organizations/api_keys/{api_key_id}/revoke`, a beta organization endpoint) turns an API key off for good, but a 5xx error leaves the outcome uncertain. After such a response the API key might still work. The correct reaction is to send the same revoke request again instead of assuming that the key is already off.